**Q: The Pinata plugin for Claude has a skill in it as well as a server, right?**

Yes. The Pinata plugin, made by Pinata and listed in the Claude marketplace on claude.com, bundles two components. One is the Pinata MCP server, and the other is the skill, whose name is written in lowercase as `pinata`. The listing sums up the contents as "the Pinata MCP server plus the pinata skill".

Both pieces come under the single plugin listing, which is marked "Anthropic verified". Together they make up the plugin whose stated purpose is to upload, share and manage files on Pinata from Claude.